An administrator who wants to define projects through Claude Desktop's managed configuration writes one object per project, giving it an ID, a name, a description and instructions, all as strings. Those objects go in an array inside the `workspace` block of the JSON configuration:

```json
{"workspace": {"managedProjects": [{"id": "<string>", "name": "<string>", "description": "<string>", "instructions": "<string>"}]}}
```

This setting, Managed projects, arrived with v20.10192.0 (2026-12-29). Plist and registry deployments refer to it by the MDM key `managedProjects`.